A property-management startup starts a fresh Claude API conversation for each tenant request, always with the same long lease manual in the system prompt. Its developer, Tomás, switched on automatic prompt caching with a top-level `cache_control={"type": "ephemeral"}`, but the first turn of every request stays expensive.

Automatic caching amortizes the prefix (the repeated opening part of the prompt) only within one conversation. In the Claude Cookbook's cost-optimization example of August 9, 2026, which used Sonnet at medium effort, every new claim rewrote the manual to the cache on its first turn. An explicit breakpoint on the system block lets later conversations read the manual instead. With the Python SDK, Tomás passes the system prompt as a block that carries its own marker:

```python
system = [
    {
        "type": "text",
        "text": SYSTEM_PROMPT,
        "cache_control": {"type": "ephemeral"},
    }
]
```